"That only affects Opus, right?" A developer on a home-inspection reporting tool asks this because her router sends photo captions to Claude Haiku 5.5, summaries to Claude Sonnet 5.5, and hard structural questions to Claude Fable 5.1. Several reports were started by a subcontractor's account and include thinking blocks, the reasoning Claude produced in earlier turns.

All three of her routes are covered. The API can drop another account's thinking block once that account is no longer in good standing, and the rule applies to requests to Claude Fable and Claude Mythos models, Claude Sonnet 5.6, Claude Sonnet 5.5 and Claude Haiku 5.5, as well as Claude Opus 5.6, Claude Opus 5.5 and Claude Opus 5. The request completes anyway, and the model answers without that reasoning. She can check `input_transformations` in each response to see which blocks were dropped.